Published asset-manager research enters a client meeting prep by topic, through a reader that is handed the topics and the platform's tool names and nothing about the client. That reader produces the findings, citations and links for each topic, and it can run without waiting for the analytics platform's portfolio save. Neither the main agent nor a `source-extract` may do this reading. The job belongs to the `claude-for-financial-advisors:research-read` subagent, which the `/pre-meeting` skill of Anthropic's Claude for Financial Advisors plugin uses for a research platform such as Capital Group.